Months of engineering and QA for each clinical registry have shrunk to a week at Carta Healthcare, by the company's own account in an April 8, 2026 Anthropic article. The change came from taking feedback from abstractors, who turn patient records into registry-ready data, and using it directly in the prompts given to Claude within the Lighthouse platform. The claim belongs to Hannah Glaser, Applied AI Applications Manager at the company, whose words were that this work "now ships in a week."